**The Anthropic managed card**

**Anthropic managed** is one of the cards on a workspace's Data retention page in the Claude Console. Selecting any card other than **Enterprise Frontier Safeguards** and saving takes your customer-owned Amazon S3 bucket off that workspace. If the card you pick is **Anthropic managed**, Anthropic Human Review turns back on by default. Enterprise Frontier Safeguards is a beta feature of Claude Platform, and this step is repeated for each workspace that uses the bucket.